Not eligible for HIPAA, and not eligible for zero data retention (ZDR) unless the deployment is self-hosted Managed Agents under Legacy ZDR: these are the data handling terms of Claude Managed Agents, a beta feature of Claude Platform. A developer checking which API calls fall under those terms can match request paths against three applicable endpoints:

```
/v1/agents
/v1/sessions
/v1/environments
```